**An override doesn't carry over to the next version**

Suppose an Owner in a Claude Enterprise organization let a blocked weekly report skill through, and its author later uploads an edit. That new version goes through skill and plugin security scanning like any other, because the earlier decision covered only the version it was made for. For that specific version, the banner disappeared and members with access could use it. This single-version scope is how allowing a version past the scan works.